The `model` parameter of a Claude API request takes an exact model ID. Punctuation counts: `claude-sonnet-4-6` is the correct form, and `claude-sonnet-4.6` is a typo that returns 404 `not_found_error`.

```text
Typo (404): claude-sonnet-4.6
Correct:    claude-sonnet-4-6
```

Take IDs from the models documentation instead of typing them from memory. Aliases are accepted as well, for example `claude-opus-5-6`.